On call for a logistics dashboard, an engineer reads a crash log that seems to begin mid-story. The last lines of error output are there, but whatever came earlier is gone.

The dashboard's agent uses the TypeScript Claude Agent SDK. When the Claude Code CLI exits with a nonzero code, the error looks like this:

```
Claude Code process exited with code 1. stderr: <tail of the CLI's stderr>
```

When the CLI wrote to stderr, its standard error stream, the message ends with just the tail of that output. To capture the full stream, he passes a `stderr` callback in the query options.

His log matching also needs a second pattern. A Claude Code process killed by a signal reports `Claude Code process terminated by signal <name>` in the same form.